**Displaying a received Zoom screen share in React**

A React app on the Zoom Video SDK for Web has to show a shared screen when sharing begins, remove it when sharing ends, and release its listeners on cleanup. One pattern subscribes with `client.on` in `useEffect` and unsubscribes with `client.off` in the returned function, for both `active-share-change` and `passively-stop-share`. An `'Active'` state leads to `stream.attachShareView(userId)`, whose element goes into a container held by a ref; otherwise `stream.detachShareView` runs and the container is emptied. This is the design of the `ScreenShare` component in the Zoom plugin (anthropics/knowledge-work-plugins).

```typescript
client.on('active-share-change', handleShareChange);
client.on('passively-stop-share', handlePassiveStop);

return () => {
  client.off('active-share-change', handleShareChange);
  client.off('passively-stop-share', handlePassiveStop);
};
```